**Advice column: planning a cheaper Claude app during a migration**

*A reader writes:* "Our product still runs an older Claude model with a prompt written for it. We are moving to a current model and want the bill to fall. I have seen benchmark figures about savings from this kind of work. Can I put them in my plan?"

*Reply:* A move from an older model and prompt to a current one is the usual setting for an eval-driven cost-reduction search. An eval is a test that scores your app's output quality. An eval hillclimb loop, which changes the app and re-scores it repeatedly, follows this search procedure when cost is the goal it was given.

Whether you can use it depends on having that eval. If you do, search for a configuration that costs less while quality stays equal or improves. If you do not, work through the no-eval checklist in order:

1. Caching
2. Input trim
3. Agent-loop hygiene
4. Output
5. Batch
6. Effort
7. Model

Notice that the model change you are planning is the last entry on that list.

As for the figures, numbers quoted in guidance on Claude cost searches reflect measured behavior on representative benchmark evals, apart from those marked as practitioner reports. They tell you what shape of result to anticipate. They were not measured on your app, so your plan should include re-measuring each one on your own eval and reporting those results.